Months ago, a bakery chain's office manager had the way Claude participates in the ordering channel changed. Now she wants the original behavior back, and her contractor plans simply to blank the value.

Blanking will not work. For a Slack channel set up for Claude Tag, a stored reply mode can be changed but never cleared. Null sent to a channel that stores no mode changes nothing, and null sent to a channel that stores one is refused.

The contractor manages the channel with `anthropic_beta_claude_tag_slack_channel`, a resource of the Anthropic Terraform provider (public beta), where `settings.reply_mode` says how Claude takes part in the channel. Deleting the attribute does not help either, because `reply_mode` keeps its current value when `settings` leaves it out. A caller that wants Claude's default behavior sends `automatic`, so the contractor selects that option instead of `mention_only`, `always_awake` or `thread`.